**Q: We route Bedrock traffic through our own server. I assumed every developer still needs AWS credentials for Claude Code, since it's Bedrock underneath. True?**

Not if the server uses identity provider sign-in. In the Enterprise Admin Console, an Amazon Bedrock proxy is a server that you enter as the **Bedrock base URL** on the **Connection** page, other than Amazon Bedrock's own endpoints. Your server fits that definition once it's entered there.

When the **Credential kind** is **Identity provider sign-in (OIDC)**, developers sign in to the proxy by running `/login` in Claude Code, and they need no AWS credentials. Each developer must be able to sign in to the proxy, so prepare it the way you would prepare a gateway.